**How to clean up after a vault-backed Managed Agents run (Python)**

A Claude Managed Agents run that calls a service such as GitHub on a user's behalf leaves five resources behind: the session, the environment it ran in, the agent, a vault (the holder of one end user's credentials) and the credential stored in that vault. Each one has its own `archive` method under `client.beta` in the Anthropic Python SDK. The production tutorial in the Claude Cookbook, published April 8, 2026, removes them in this order:

```python
from utilities import wait_for_idle_status

wait_for_idle_status(client, session.id)
client.beta.sessions.archive(session.id)
client.beta.environments.archive(env.id)
client.beta.agents.archive(agent.id)
client.beta.vaults.credentials.archive(credential.id, vault_id=vault.id)
client.beta.vaults.archive(vault.id)
```

1. Wait until the session is idle. `wait_for_idle_status` comes from the cookbook's own `utilities` module and is not an SDK method.
2. Archive the session, then the environment, then the agent. Each of these three calls takes the resource's ID.
3. Archive the credential. Its endpoint is separate from the vault's, and it needs the owning vault's ID in `vault_id` as well as the credential ID.
4. Archive the vault last.

Steps 3 and 4 go in that order because archiving a vault does not automatically archive the credentials inside it. For a clean sweep, handle the credentials first.

Archiving keeps each record for audit and retrieval, tears down any live container, and stops the resource from counting against workspace quotas.